**Q: Admin here. Where did the Routines toggle for Claude Code on the web go?**

Look under Admin settings → Capabilities → Remote sessions. The Claude Code 2.1.280 release, on September 22, 2026, moved the admin on/off setting for Routines in Claude Code on the web to that location. If you habitually start from the Claude Code admin page, you can still get there, because the release gave that page a link to the setting. Any internal runbook that describes the earlier location should now point to Remote sessions under Capabilities.